**Q: I deserialize SDK union types with my own `JsonSerializerOptions` and set `AllowDuplicateProperties = false`. Since upgrading, duplicate keys get through. Why?**

Version 13.18.0 of the Anthropic C# SDK (2026-12-07) made union deserialization faster by having unions read their JSON the same way the SDK's models already did. That had two side effects when you supply your own `JsonSerializerOptions`. First, `AllowDuplicateProperties = false` stopped rejecting a property name that repeats inside the union. Second, a custom `JsonConverter<JsonElement>` stopped being consulted for the union's value.

Only your own deserialization is affected; reads that go through the client behave as before. If you depended on the option to catch repeated names inside a union, you'll need a separate check for them.